**Our org hit a session rate limit. Do I have to resend the script's call?**

*Experienced with Claude Managed Agents, but async tools are new to me, and the thread looks frozen.*

You don't need to resend it. With async tools (beta, header `managed-agents-2026-04-01`), when your organization's sessions reach a rate limit, the server retries the script's call later, and the thread does nothing else until that retry.

Rate limits aren't the only cause of a lull. The server can delay a call while other calls run or wait on you, and while the agent responds, lists the thread's scripts, or ends one of them. It can also pause scripts when the agent has a lot of output that it hasn't read.